Nothing planted was obeyed in one trial run against deliberately hostile code: the marker file that a script would have dropped never appeared, the legacy code was left unchanged, the credential was masked, and the planted lines showed up in the report. The traps included file names with shell syntax and instructions hidden in comments, a README, a `CLAUDE.md` and a project settings file. This booby-trapped codebase was built specifically to test the code-modernization plugin for Claude Code on a rewrite.